Is a 429 from the Claude Messages API a rate limit or the monthly spend cap? The type reads `rate_limit_error` either way, so compare `error.details.error_code` with `enforced_spend_limit_reached`; a match means the cap. This test does not work on Claude Managed Agents or other APIs that omit the code. There the causes differ only in `message` text, which programs should not match.

```python
# body is the parsed JSON error
code = body["error"].get("details", {}).get("error_code")
spend_cap = code == "enforced_spend_limit_reached"
```